# Questions and Answers: Sign-In, GitHub Enterprise, and Forks with /ship

`/ship` is the Claude Code command that opens a pull request or merge request, reviews the change, and keeps working on the request from your session in what is called a watch. `/steward` starts a watch on an existing request.

**`/ship` opened no pull request on GitHub Enterprise and said `doesn't show a sign-in there`. What now?**
Sign the GitHub CLI, `gh`, in to your Enterprise host from your shell:

```
gh auth login --hostname HOST
```

**The message says `can't tell that the remote` instead.**
For that one, push the branch and open the pull request on your own.

**Can I use `/ship` from a GitHub fork?**
Yes, after two manual steps: push the branch and open the pull request yourself, then run `/ship`. If you want Claude to watch the pull request, your checkout needs a remote for the repository that the pull request goes into as well.

**My code is on GitLab, Bitbucket, or Azure DevOps. What do sign-in messages look like there?**
They can start with `Sign in to GitLab so` or `git gave Claude Code no sign-in for`. Carry out any steps that the message lists.

**Why does a message mention `gh` or GitHub when my project is on Bitbucket?**
Check `git remote -v` in your shell. A remote on github.com leads both `/ship` and `/steward` to treat the checkout as a GitHub checkout, and the same holds for GitLab and Azure DevOps projects. When that remote serves no purpose for you, delete it, for example with `git remote remove upstream`.